Simulating what a webhook would send leaves the webhook's sender untested. In a fictional incident written for Anthropic's On-Call Kit, every earlier end-to-end test had done exactly that, because triggering a real deploy was inconvenient, and three "verified" claims traced back to tests that bypassed the broken component. The lesson drawn is that such tests have to start where production traffic enters, and an untriggerable sender is recorded as a known coverage gap. The kit's deploy-rollout triage reference carries this rule.